# Administrator questions about limiting Web Fetch in Claude Desktop on 3P

Web Fetch is the built-in tool that retrieves a URL, and `allowedEgressHosts` is the egress allowlist in Claude Desktop on third-party (3P).

**Does an empty list stop every fetch?**
It isn't enough alone. Blocking all fetches, in Code sessions too, takes `allowedEgressHosts` set to `[]` and `"WebFetch"` added to `disabledBuiltinTools`. An organization that routes Web Fetch through its own MCP server must stop that server's fetches as well.

**I removed a host. When does it close?**
In version 20.3155.0 or later, the running app applies the list after its next configuration check, and open chats, tasks, and Code sessions follow it from the next message. Code sessions over SSH, in WSL, or with background work keep the old list until they start again, so users are still asked to restart.

**Can it stay open longer?**
Yes, if the configuration comes from the Enterprise Admin Console or a bootstrap server. When another changed setting needs a restart, the list waits for that restart. Before 20.3155.0, list changes from either place always wait for it.

**With `{ "host": "*", "tools": ["WebFetch"] }` (20.3155.0 or later), does Claude ask before opening public pages?**
In the Claude tab, it doesn't ask when the user supplied the address, Web Search found the page, a page already read on the same site links to it, or another list entry names its host. Otherwise the permission mode decides: the safety classifier in Auto mode (usually with no question), no question in Skip all approvals, and a question in any other mode. An unattended scheduled run continues without the page.